Headless Linux machines get two extra setup steps before joining a Zoom Video SDK session, according to the Session Join Pattern guide in the partner-built Zoom plugin. One is installing a package with `sudo apt install -y pulseaudio`. The other is creating a small file whose contents are:

```
[General]
system.audio.type=default
```

The guide builds it with two `echo` commands after running `mkdir -p ~/.config`, and the file it produces is `~/.config/zoomus.conf`.